**So `did not accept` turned up in the session's deployment log while I was testing Keycloak with self-hosted Claude Managed Agents. Is that a pass or a failure?**

That depends on what you changed before the call. Two test changes to the Keycloak realm must produce `did not accept`, so for them it is a pass.

The first is the role removal test. For each role, you remove only that role from the test agent's user and call a tool that needs it. The second is changing the MCP server's URL in the **Audience** mapper of every client scope.

The other two tests, on the **Custom audience mapping** and the executor's claim name, expect an `answer` of `invalid_grant` and `invalid_request` instead. Once you undo a change, the same call must work.